Dmitri's internal dashboard already listens on port 8080, and he wants to run Claude Code cloud sessions on the same Linux server. He also wants his monitoring to check that the new process is alive.

The self-hosted runner, which executes those sessions in a self-hosted environment (public beta for Team and Enterprise plans), has a listener that serves `/healthz` and `/metrics`. Its default port is `8080`, the one Dmitri's dashboard uses. He moves it with `--health-port <port>` or the `SELF_HOSTED_RUNNER_HEALTH_PORT` variable, then points his monitoring at the new port.

```bash
claude self-hosted-runner \
  --environment-secret-file /etc/runner/secret \
  --health-port 9090
```

Someone who needs neither endpoint can pass `--health-port 0`, which disables the listener. When the flag and the variable are both set, the flag takes precedence.